**Output files of a hill-climbing round**

`vN/results.jsonl`, `vN/summary.json` and `vN/traces/<id>_rep<k>.json` are the outputs that each round of the `/claude-api hillclimb` loop writes when it evaluates a Claude-powered app, with `vN` being the round's directory. The first holds per-case results, the second the aggregate, and the third a transcript for every case and rep. `trajectory/scores.tsv` has a different origin: the report builder, full or lite, regenerates it from those files, and the runner does not write it.